**`updated_at` on plugins after a marketplace default changes**

`updated_at` on a plugin stays at its previous value when the default installation setting of the plugin's marketplace is changed through the Claude Enterprise Plugins API. This is true for every plugin in the marketplace, including those that inherit the default and now report a new `organization_installation_preference`. No event is recorded for the individual plugins either. The whole change appears as one `marketplace_updated` event.